**Q: Which Find Your Great connector tools deal with work activity and impact? Exact names, please.**

The Claude marketplace listing for Find Your Great, a connector that gives Claude read-only access to a record of the user's work, includes these tools for activity and impact:

```
list_activities
get_activity_detail
get_project_detail
get_decision_detail
get_meeting_detail
get_meeting_feedback
get_episode_detail
get_feature_detail
get_impact_summary
get_impact_stats
get_impact_model
get_impact_feed_detail
get_what_you_do_summary
```

Five names contain the word "impact" or summarize the user's work, two concern meetings, and `list_activities` is the only one here that begins with `list_`. These 13 are part of a set of 44 tools, all of which the listing describes as read-only.